The Claude Code sandbox applies only to the shell commands that Claude runs. Hooks (scripts that Claude Code triggers around Claude's actions) and local MCP servers run outside it, so hook settings and MCP settings are what restrict them. The `!` prompt is another limit: an engineer can type a command there and run it outside the sandbox, with the same access they have in any terminal outside Claude Code.